Minutes before a meeting, a corporate development manager switches her valuation spreadsheet to a different scenario, and the column that should pick up that scenario's numbers stays the same. She has to find the broken link quickly.

The troubleshooting guide of the dcf-model skill, in Anthropic's anthropics/financial-services repository, describes this discounted cash flow (DCF) problem as "Consolidation column not updating when switching scenarios". The switch is the case selector, a cell whose value chooses the scenario.

Following the guide, she first verifies that the case selector cell contains 1, 2, or 3. She then checks that the INDEX/OFFSET formulas reference the correct row range and the correct selector cell. Finally, she ensures that the formulas point to the selector with absolute references, meaning addresses fixed with dollar signs, as in the guide's example:

```
$B$6
```